**How do I control which audience a Google ID token from the self-hosted Agent Proxy can be issued for?**

Use the `audiences` field. In the secrets file of Claude Code's self-hosted Agent Proxy, an entry with `identity: gcp_id_token` has the proxy create ID tokens as its own Google Cloud identity for the entry's allowed hosts. For each of those hosts, `audiences` can name the only audiences that a token for that host may be for.

With no audiences listed, a token's audience has to be the host's own URL. If your service expects an audience different from the host's URL, list that audience for the host in `audiences`, then restart the proxy.